**One-time status updates from Claude Tag**

Claude Tag gives a one-time status update when someone asks `@Claude` for one in the Slack project channel. For example:

```text
@Claude where are we on the migration? What's blocked and on whom?
```

The digest arrives in the thread and covers what moved, what is blocked, and on whom. Claude builds it from the channel's history plus any trackers connected to the channel.